**Q: Which subjects does the customer-research skill treat as too sensitive for Claude to answer on its own?**

Four subject areas call for escalating or verifying instead of a direct answer under the customer-research skill in Anthropic's customer-support plugin. The first is product roadmap commitments or timelines. The second is pricing, legal terms or contract-specific questions. Security, compliance and data handling questions make up the third, and the fourth is anything involving a specific customer's custom configuration. A customer asking when a planned feature will ship falls in the first group, and one asking what their contract entitles them to falls in the second.